**Nightly deployment: must I recreate it for async tools?**

*We have a Claude Managed Agents scheduled deployment that runs every night. To get async tools, I expect I have to delete it and build a new one. True?*

No. Scheduled deployments accept the `async_tools` field on both create and update, unlike sessions, where it is create-only. Each run's session copies the deployment's value, so a change applies from the next run.

Expect a model support check at two moments: when you turn async tools on, and when you change the agent while they're on. It's the same check as at session creation, covering the agent's model after any overrides and the model of each predefined agent that it lists, but not the advisor's model.